A team that wants something from Claude for everyday use can ask for live data and a visible refresh time in the request itself:

```
Make an artifact my team can use daily. Pull live data from [connector], and show when the data was last refreshed.
```

The user replaces `[connector]` with the connector to draw data from. What this prompt requests is a living artifact, one that people keep returning to and that requires upkeep. The example is Kevin Martin's, from his December 16, 2026 article "How the Claude Code team uses Artifacts."